**If availability works out to 118%, I assume Claude for Manufacturing's daily-production-report skill caps it at 100% so the report looks sane. Correct?**

No. When any of the three OEE components (availability, performance or quality) falls outside 0–100%, the skill tells Claude to report the value along with the likely denominator cause. Its instruction on capping is two words: "Never clamp".

Availability is run time divided by planned production time, so a machine that ran hours it was never scheduled for can exceed 100%. The skill's OEE reference treats an availability of 118% as a finding about the schedule definition, and says that silently capping it hides both the overtime and the definitional problem.